**Q: My manager wants a ballpark for what it costs to have Claude contextualize our chunks before embedding. Has Anthropic published any figure?**

One worked example appeared in the Claude Cookbook contextual retrieval guide, published September 13, 2024. It covered Contextual Embeddings, in which Claude generates a short description for each chunk, with prompt caching used so that the full document is written to the cache once and read back for later chunks.

The assumptions were 800-token chunks, 8k-token documents and 100 tokens of generated context per chunk. Under them, the total cost was $1.02 per million document tokens, paid once at ingestion and not per query. Treat it as a dated example tied to those sizes. Cache read pricing differs by model, so work out your own estimate for the model you choose.